The `marketing-monday` skill in Anthropic's Small Business plugin is meant for moments when an owner asks how the business is growing rather than how it is paying its bills. Its description lists trigger phrasings such as "how's marketing doing," "give me my Monday growth brief," and "set up a weekly marketing update." It suits a recurring check or a one-off check. The skill offers a weekly cadence one time and sets up that schedule if the owner says yes.